**I've run a few hundred test sessions with Claude Managed Agents this month. I figured each one was fire-and-forget, with nothing left behind. True?**

That assumption doesn't hold. A session in Claude Managed Agents (beta), which is where the agent works and uses its tools, is a stateful resource. Its transcript persists until you delete it, so the transcripts from your test runs are still there unless you have already deleted them. If you want them gone, deletion is a step you take yourself. Related to this, Managed Agents is not eligible for zero data retention (ZDR), except for self-hosted Managed Agents under Legacy ZDR.